Worried that a cheaper model would mean smaller uploads, the founder of a knitting-pattern checker has kept everything on the legacy Claude Opus 5.5. Users submit whole pattern books, so size limits matter as much as the bill.

Across these Claude models, price moves while the size limits stay put. Each has a 1M-token context window and 128K max output on the synchronous Messages API. Base prices per million tokens are:

| Model | Input | Output |
| :-- | :-- | :-- |
| Claude Fable 5.2 | $8 | $40 |
| Claude Opus 5.5 | $4 | $20 |
| Claude Sonnet 5.6 | $2 | $10 |
| Claude Haiku 5.5 | from $0.10 | from $0.50 |

Claude Sonnet 5.6 costs half of Claude Opus 5.5, and Claude Fable 5.2 costs double. The Claude Haiku 5.5 figures are starting prices. Any of them takes the same pattern books.